CNA TAIWAN NEWS, the Claude connector to the database of Taiwan's CNA (中央社), lists four render tools: `render-brief`, `render-knowledge-graph`, `render-newspaper` and `render-timeline`. They are the tools in its marketplace listing whose names begin with `render-`, and they sit alongside the connector's news, photo and video, and fact-check tools.